A developer on a warehouse robotics dashboard wants to break her authorization settings on purpose, one at a time, to see that bad requests get refused. Her first draft reuses one agent session throughout and restores all settings at the end.

Her agents run on self-hosted Claude Managed Agents, with a Keycloak realm accepting the deployment's signed workload authorization grants. The Keycloak configuration tests follow a stricter pattern. For each test:

1. Make the one change, such as removing a role or altering the **Custom audience mapping** value.
2. Have the test agent, whose Keycloak user holds the role of every scope, call a tool on the MCP server.
3. Check the session's deployment log for the expected result.
4. Undo the change and make the same call, which must now work.

Every call, including the one after the undo, needs a new session and a vault credential with every scope.